**`document_integrity` in the claude-for-manufacturing geometry estimate**

`document_integrity` is a required object in the geometry estimate contract of the claude-for-manufacturing plugin, kept in the GitHub repository anthropics/claude-plugins-official. A geometry estimate describes a part as the plant would make it, often modeled in the Fusion CAD tool. The object guards against a fault in the Fusion connector, which can replay an earlier script into every later call until Fusion restarts. That replay leaves geometry nobody asked for in the document. Bodies and sketches are therefore listed before and after every design step, and the outcome of the check travels with the estimate.